**Worked example: a nightly summarization job that starts getting 429s**

A nightly job sends long support transcripts to the Claude API through an Anthropic SDK and asks for short summaries. It sends only a modest number of requests each minute, yet partway through the run some calls end in HTTP 429 (`rate_limit_error`).

*Step 1: list the limits that could be responsible.* Three per-minute limits can produce a 429: requests per minute (RPM), input tokens per minute (ITPM) and output tokens per minute (OTPM). Going over any one of them is enough. This job has few requests, large inputs and small outputs, so ITPM is the first suspect.

*Step 2: confirm it from the response headers.* Headers matching `anthropic-ratelimit-*-limit` report the limits, and those matching `anthropic-ratelimit-*-remaining` report how much quota is left. Logging both families on every 429 shows which quota ran out.

*Step 3: read the wait time.* Suppose a failed response carries this header:

```
retry-after: 20
```

The value is in seconds, so the job should hold off for 20 seconds before sending again. Had the header been missing, the organization's monthly spend cap would be the cause to investigate, because a spend-cap 429 has no `retry-after` and retries fail until access resumes.

*Step 4: account for what the SDK already did.* The Anthropic SDKs retry 429 and 5xx responses on their own, using exponential backoff (each wait longer than the one before), and the default is `max_retries=2`. A rate-limit 429 that reaches the job's code under the default has therefore survived those automatic retries, which points to sending fewer input tokens each minute as the remedy.